Before designing her own coding helper, a platform engineer named Ingrid wants a proven example of which basic abilities to hand an AI that works on a codebase.

Claude Code is a good model to study, because it is an agent built on generic, flexible tools. As described in Claude Academy's course on Claude with Google Cloud's Vertex AI, its tools are these:

- `bash` runs commands.
- `glob` finds files.
- `grep` searches file contents.
- `LS` lists files.
- `read` reads a file.
- `write` creates a file.
- `edit` edits a file.
- `webfetch` fetches a URL.

None of them is tied to one particular job. The course presents this set as a demonstration of reasonably abstract tools, which Claude combines to reach a goal. Ingrid can give her own agent similarly general tools instead of a separate one for every development task.